After a week of trials, a developer building a recipe-planning agent wonders what became of all the test conversations. He had assumed they vanish when each run finishes, particularly because the tools execute on his own server.

They remain. In Claude Managed Agents (beta, header `managed-agents-2026-04-01`), sessions are stateful resources, and their transcripts persist until you delete them. Clearing out the trial conversations is a step that he has to take himself.

The zero data retention (ZDR) status has one rule and one exception. Managed Agents is not eligible for ZDR, except for self-hosted Managed Agents under Legacy ZDR. That exception has two conditions, self-hosting and Legacy ZDR, so running a self-hosted sandbox on his server does not make the setup eligible without Legacy ZDR.